A high school computer science teacher passed several Anthropic courses on anthropic.skilljar.com and wants proof of them for a professional development file. He has heard the old site is shutting down and worries that his certificates will vanish or lose their dates.

Claude Academy keeps them once he imports his Skilljar history, which requires a Claude account with the same email he used on Skilljar. After the import, every certificate shows up on Your learning, the page that lists his courses and achievements, as a completion badge carrying the date he originally earned it. He can download or share each badge from there.

If he also wants the certificate PDFs from the old site, he must save them before anthropic.skilljar.com closes in early December. After the closure, that site no longer allows certificate downloads.